**Time-bucket usage and cost reports in the Python SDK**

When an organization's usage or cost is wanted as time buckets, the endpoints are GET /v1/organizations/analytics/usage_report and GET /v1/organizations/analytics/cost_report. Usage buckets have the type `BetaAnalyticsUsageReportTimeBucket`, cost buckets have the type `BetaAnalyticsCostReportTimeBucket`, and a `SyncReportPageCursor` carries either. In the Anthropic Python SDK the corresponding beta calls are `client.beta.organization.analytics.usage_report.list(**params)` and `client.beta.organization.analytics.cost_report.list(**params)`.

```python
client.beta.organization.analytics.cost_report.list(**params)
# SyncReportPageCursor[BetaAnalyticsCostReportTimeBucket]
client.beta.organization.analytics.usage_report.list(**params)
# SyncReportPageCursor[BetaAnalyticsUsageReportTimeBucket]
```